Java's `Map` type doesn't translate into named schema properties when the Claude Java SDK derives a JSON schema for structured outputs. A field of that type produces an empty `"properties"` field. The SDK requires each class to define at least one property, so the empty result leads to a validation error. The `countsByItem` field here causes it.

```java
static class Inventory {
    public String warehouse;
    public Map<String, Integer> countsByItem;
}
```